New conversations run without trouble in a data-cleanup agent built with the Claude Agent SDK. One older conversation fails with a 403 each time the developer tries to continue it. It was started months earlier, while the project still ran under a partner company's organization.

That history is a likely explanation. In Claude Code and in the Claude Agent SDK, continuing a conversation that comes from another organization can cause a 403.

In general, a 403 `permission_error` from the Claude API means that the API key lacks permission to use the specified resource, and the usual check is the organization's access and workspace settings in the Claude Console. When the 403 appears only on a continued conversation in Claude Code or the Claude Agent SDK, also find out which organization that conversation came from and compare it with the one now in use.